Halfway through Stage 2 of Anthropic's Agent SDK workshop (anthropics/agent-sdk-workshop), a product manager named Dele notices that replies take much longer than before. He keeps killing the process, assuming that it has frozen.

Part of that delay is expected. Stage 2 uses sub-agents, which the main agent delegates work to, and each sub-agent spawn is its own API round-trip. Two sub-agents easily add 5–10 seconds. The first request to the API also takes a few seconds to warm up, and later requests are faster.

If the wait seems longer than that explains, Dele can rule out a network problem with a plain request:

```bash
curl https://api.anthropic.com/
```

One other cause of hanging is a mistyped tool name in `allowed_tools`, which shows up as repeated failed tool calls in the console.